Suppose Claude Code's Write tool adds lines in an edit that is accepted, and a developer deletes those lines the next day. The Claude Code analytics dashboard keeps counting them, because later deletion does not lower the figure. Lines that the Edit or Write tool removed in an accepted edit count too, while rejected suggestions add nothing. The metric that behaves this way is "Lines of code accepted".